A missing `ProcessedAt` value changes how a reconnecting C# client treats an event in the history of a Claude Managed Agents session (beta). While working out which tool calls are still waiting for an answer, the client disregards such events. It also leaves their IDs out of its record of handled events, so they aren't skipped when it later reads the new stream. The search for waiting calls covers the whole history, obtained with `(await client.Beta.Sessions.Events.List(session.ID)).Paginate()`.